`oauth_conditional_access` demonstrates that a placeholder, the stand-in record for a missing activity, feeds into later runs of the Compliance API's daily Security posture check. On run 1, your first run, nothing is stored and the response shows an `attestation` with `state` `review_due`. That is row 10, Look into, so you store a placeholder at once with no review. Run 2 returns the same response, but the placeholder now counts on the stored side. The control fits row 5, Expected, and you act once on `review_due`.